**Two symptoms that send you back to setup**

A flagged message read that returns 403 on Claude Platform on AWS or Claude Models on Google Cloud (Anthropic managed) calls for the same response as a request to list Safety Cases that fails with 404, 403, or 401. In both cases, go back over how access to the Safety Cases API was configured, without skipping any step. The procedure to check against is named "Get access."